`git push` is one way for an agent to send files out of its sandbox when self-hosted Claude Managed Agents runs on Kubernetes or Docker Compose. The alternative is to have the agent upload the files. For the inbound direction, attach Git repositories to the session. These two platforms also support the Files API, which attaches files to a session and downloads the session's outputs.